**`Tool execution failed`, `No ANTHROPIC_API_KEY found`, `TypeError` and `BadRequestError`**

Four messages in the TypeScript client from the Model Context Protocol (MCP) "Build an MCP client" tutorial each have a matching check. For `Tool execution failed`, verify that the tool's required environment variables are set. For `No ANTHROPIC_API_KEY found`, check the `.env` file and environment variables. For `TypeError`, ensure that the tool arguments use the correct types. For `BadRequestError`, ensure that there are enough credits to access the Anthropic API.